**Q: My Fusion connector script built the same feature twice, and the value I returned never came back. What am I doing wrong?**

The CAD adapter reference in the Claude for Manufacturing plugin covers both symptoms. A script has to define `run(context)`, because top-level code fails. The tool then calls `run()` itself, so a script that also calls `run()` at the bottom executes twice, and any write in it runs twice. The reference puts the rule as "Define it; never call it."

The missing value is expected as well. Return values are discarded, and `print()` is the only output channel, so every value you need back has to be printed. Remove the trailing `run()` call and print your results from inside the function.